**Judgment, irreversibility and user input**

Approving a production deployment needs a person's judgment, deleting all test data cannot be undone, and a setup wizard depends on input from the user. The plugin-dev plugin's command-development skill uses these as its examples of manual-only commands, destructive operations and interactive workflows. In its frontmatter reference for Claude Code slash commands, all three kinds get the same setting, which leaves invocation to a user typing the command: `disable-model-invocation: true`.

```yaml
---
description: Approve deployment to production
disable-model-invocation: true
---
```